A move from Vertex AI to Claude Models on Google Cloud (Anthropic managed) has five parts, preceded by a check of data-location needs, since Vertex AI's regional and multi-region endpoints have no counterpart. Complete the first-time setup and grant `roles/claude.user`. Then replace the client, set the project and workspace ID, and turn the `@` before the date in older model IDs into a hyphen. The two IDs can come from the environment:

```bash
export ANTHROPIC_GOOGLE_CLOUD_PROJECT="<project-id>"
export ANTHROPIC_GOOGLE_CLOUD_WORKSPACE_ID="wrkspc_..."
```